**How to Render and Check a Slide Under the fsi-strip-profile Skill**

The fsi-strip-profile skill, from the investment-banking plugin in Anthropic's anthropics/financial-services repository, gives Claude a fixed loop to run for each slide of a company profile.

1. **Build a single slide.** Create only the current slide, using PptxGenJS.

2. **Convert it to an image.** This step is mandatory, because the slide has to be verified visually:

```bash
soffice --headless --convert-to pdf presentation.pptx
pdftoppm -jpeg -r 150 -f 1 -l 1 presentation.pdf slide
```

3. **Examine the rendered image.** The review is mandatory as well and has four checks: text elements that overlap, text cut off at boundaries, charts that leave their containers or lose axis labels, and content that bleeds from one quadrant into another. On every page, look specifically for table rows colliding with the text below them, x-axis labels cut off at the bottom, long bullets wrapping into adjacent content, titles overlapping the content beneath, legends overlapping chart elements, and footer/source text colliding with main content.

4. **Fix any overlap or cutoff immediately, in a set order.** Reduce the font size by 1-2pt first. Shorten the text second, by abbreviating or removing less critical information. Adjust element positions or container sizes third. Then re-render and verify again, and do not move on until all text fits cleanly.

5. **Present the result.** Show the user the slide image together with a download link.

6. **Stop.** Wait for explicit user approval before creating the next slide.